Before leaving for lunch, Lena, a property manager, asked Claude to go through a folder of lease documents on her laptop and draft renewal letters. She shut the lid and came back to find the job stopped halfway. She was running a local session of Claude Cowork, the feature where Claude works through the steps of a described task. A local session depends on the Claude Desktop app staying open from the start of the task to its end. Closing the app, or letting the computer go to sleep, may end the session. Next time Lena runs a local task, she should leave Claude Desktop open and keep the laptop awake until Claude has finished.